**How do I look up just one role in my organization through the Claude API's compliance endpoints?**

Use Get Compliance Role, one of the Claude API's compliance endpoints. It is a `GET` request that returns a single role belonging to an organization:

```
GET /v1/compliance/organizations/{org_uuid}/roles/{role_id}
```

Put your organization's UUID in place of `{org_uuid}` and the role's identifier in place of `{role_id}`. The base URL is `https://api.anthropic.com`. A successful call comes back with status 200 and a JSON object describing that one role: its identifier, name, description, and the timestamps for when it was created and last updated.